**Limits of matching on `actor.groups[].name`**

The `name` on each `actor.groups` entry in an Inference hooks request is a label for one of the user's groups, and it is neither unique nor stable. More than one group can carry the same name, and a group's name can change. For the AI security server that returns allow or deny verdicts in a Claude Enterprise organization, this has two effects. A rule keyed to a name covers all groups that have it, and the rule no longer covers a group once that group is renamed.